**A weekday briefing with no server to keep alive**

Someone who wants a morning summary of Slack and GitHub activity without keeping a process running can have Claude Managed Agents start the work on a schedule. That is the design of `managed-agents/daily-brief`, the Daily brief example in the anthropics/claude-quickstarts repository, which is built as a scheduled deployment and not as an app. Two tools must be installed to use it: `jq`, and the `ant` command-line tool at 2.0 or newer.